**Spans from the Claude C# client arrive by subscription**

Someone searching the Anthropic C# SDK for a setting that points a client at a particular OpenTelemetry tracer provider will find none. Providers opt in instead, and the SDK's spans reach all of those that have done so, whether there is one or several. Opting in is a single builder call, `AddSource`, with the pattern `com.anthropic.sdk.csharp*`:

```csharp
using var tracerProvider = Sdk.CreateTracerProviderBuilder()
    .AddSource("com.anthropic.sdk.csharp*")
    .AddConsoleExporter()
    .Build();
```

This registration belongs ahead of the first Claude API call that you want traced.